**Decision guide: choosing a pattern for getting JSON from Claude**

**Will the application define tools?** If so, the Claude Cookbook recipe "Extracting structured JSON using Claude and tool use", published April 3, 2024, is the one to follow. It uses the Anthropic Python SDK and defines a custom tool whose `input_schema` spells out the JSON that Claude should produce. If the goal is structured JSON with no tools involved, that recipe names a different cookbook as the alternative: "How to enable JSON mode".

**What kind of task is it?** The tool-based recipe covers tasks such as summarization, entity extraction and sentiment analysis, each with its own tool and schema. An article summary calls for one object of fields, as in the `print_summary` tool. A list of items found in a text calls for an array of objects, as in the `print_entities` tool. That tool requires an `entities` array, and every item in it must have the string fields `name`, `type` and `context`. In the sample run with `claude-haiku-5-5`, one entry was `{'name': 'Google', 'type': 'ORGANIZATION', 'context': 'John works at Google in New York.'}`.

**Where does the input come from?** Text already held in a Python string goes straight into the prompt, as in the entity example. A web page needs an extra step first. The summarization example fetches the page with `requests`, parses it with BeautifulSoup's `"html.parser"`, and keeps the text of the `<p>` elements, joined by spaces:

```python
response = requests.get(url, timeout=30)
soup = BeautifulSoup(response.text, "html.parser")
article = " ".join([p.text for p in soup.find_all("p")])
```

Here `url` is the address of the page, and the resulting `article` string is what gets inserted into the prompt for Claude.